**Briefing for product teams: Claude Skills and frontend design**

*Document.* "Improving frontend design through Skills" is an Anthropic article on claude.com, dated November 12, 2025. It offers best practices for getting richer, more customized frontend design out of Claude by using Skills.

*Problem.* Anthropic observes that an unguided LLM building a landing page will almost always settle on Inter fonts, minimal animations and purple gradients over white. Teams shipping customer-facing products are affected most directly: the look undermines brand identity, and the interface is immediately recognized as AI-generated and dismissed.

*Mechanism.* A skill is a document of instructions, constraints and domain knowledge, often written in markdown and kept in a designated directory. Claude reads it with simple file-reading tools, adding to its context progressively at runtime instead of loading everything upfront.

*Requirement.* Claude needs both the skills and the tools to read them. With those in place, Anthropic says, it can pick out and load the relevant skill by itself based on the task. A request for a landing page or a React component can lead it to load a frontend design skill and follow those instructions just-in-time.

*Asset.* Anthropic developed a general-purpose prompt, `<frontend_aesthetics>`, of roughly 400 tokens. Its size lets it load without bloating context, including as a skill. By Anthropic's own assessment it dramatically improves typography, color, motion and backgrounds. The prompt opens by warning the model about its pull toward generic output, which users call the "AI slop" aesthetic, and asks for creative, distinctive frontends.